**Review comments on a proposed Claude network configuration**

The proposal concerns Claude's code execution and file creation, which runs code in a sandboxed container, in a Team or Enterprise organization. It reads: "Set network access to All domains now. If we get nervous, toggling Allow network egress off will stop all data from leaving."

**Comment 1: All domains is the riskiest option.** It gives Claude full internet access apart from domains on Anthropic's legal blocklist. It does offer maximum flexibility, and network access is what lets Claude install packages, pull real-time data and interact with web services. The security considerations still need review before it is enabled.

**Comment 2: consider reversing the order.** For cautious organizations, Anthropic recommends beginning with network access off, the most secure configuration. Package managers such as pip and npm come next, followed by specific domains added to an allowlist as business requirements arise.

**Comment 3: "stop all data" is incorrect because of MCP.** When MCP (Model Context Protocol) integrations are enabled, those connections can communicate over the network regardless of the egress setting. File transfers with connectors are part of that. Add a separate evaluation of MCP configurations.

**Comment 4: it is also incorrect because of artifacts.** With artifacts enabled, Claude can read the artifacts a user can open and save to many of them, including shared and public ones, even with egress off. An attacker could trick Claude into saving data to an artifact other people can open. Add a separate evaluation of artifact sharing settings.